**Handling several tool calls in one Claude response (Ruby MCP client)**

When Claude asks for, say, two tools at once, the Ruby MCP (Model Context Protocol) tutorial client executes both and answers with a single user message rather than one per tool. Every `tool_use` request needs a matching `tool_result`, linked by `tool_use_id` and marked with `is_error`. The cycle continues until Claude stops requesting tools or ten rounds pass, a bound named `MAX_TOOL_TURNS`.

```ruby
messages << { role: "assistant", content: assistant_content(response) }
messages << { role: "user", content: tool_results }

response = chat(messages, available_tools)
```